An operations dashboard lets engineers open a tab to watch a Claude Managed Agents session draft an incident summary. One engineer who joins midway sees no text appear gradually, while a colleague who was already watching sees it grow.

This follows from how live previews are delivered. The incremental `event_delta` events go only to the connection that opted in, and only while that connection is open. The rule is the same for the session-level stream and for each thread's own stream. A connection opened after a model request started receives no deltas for that in-flight event.

Each connection opts in for itself, ideally before work begins. In the Python SDK:

```python
stream = client.beta.sessions.events.stream(
    session_id=session.id,
    event_deltas=["agent.message"],
)
```

For the late tab, the text to render is the buffered `agent.message`, the complete event emitted once the model request finishes.